**The dashboard publish failed and the skill didn't offer to retry afterward. Why not?**

That is intended behavior in the Claude for Manufacturing plugin. A fallback run is one where the artifact tools are missing or a call fails, so the page is delivered in the conversation and the dashboard is left un-updated. For such runs, `live-dashboard.md` tells skills never to offer to publish "later" or "once X is confirmed," because that promises a run nobody has scheduled. Skills are also told never to say "updated," "published," "scheduled" or "shared" on a fallback run. They state plainly that the dashboard was not updated and briefly say why.